"Take a view, don't hedge everything" is the tone set for the opening argument of a single-company earnings preview. Its length is capped at two or three brief paragraphs. It starts with 1-2 sentences of expectations for the earnings print, and between four and six bullets follow, addressing the key debates, the drivers that would move the stock, metrics worth watching, expected guidance, and how the report's EPS estimate compares with consensus. Claude receives these instructions for the executive thesis from the earnings-preview-single skill in the S&P Global plugin.